**I assumed Claude for Government blocks requests by default if the tenant allowlist header is missing. Is it fail-closed like that?**

It is not. A request with no `Anthropic-Allowed-Tenant-Ids` header has no tenant restriction applied to it. The logic runs on every request: Claude for Government takes the authenticated user's tenant and checks it against the tenant IDs in the header that your proxy injected. If the header is there and the user's tenant isn't among the IDs, the request is refused. If the header isn't there, nothing is restricted. Enforcement therefore depends on your proxy adding the header and on devices routing through that proxy.